`ultrathink` is a word you put in a single Claude Code prompt when only that next message needs deeper thinking. It is the alternative to changing the effort setting, which you adjust with `/effort` and which is the main control for how long Claude thinks. A typical use is one tricky question in the middle of otherwise routine work:

```
ultrathink: why does this retry loop sometimes run twice?
```